A freelance developer named Tomás has an empty React Native project for a yoga studio that wants live classes in its app. He is looking at the app's startup code and wondering what has to be in place before any meeting logic can be written.

According to the Zoom plugin for Claude, a partner-built plugin in the anthropics/knowledge-work-plugins repository, the recommended lifecycle for the Zoom Meeting SDK in React Native begins at bootstrap: the app wraps its tree with `ZoomSDKProvider`. In the plugin's description of the layers, `ZoomSDKProvider` sits directly below the React UI and above the JavaScript wrapper, `ZoomSDK.ts`, which leads on to the native code.

So Tomás adds the provider around his component tree first. Running `initSDK` is the second step, and the `isInitialized()` check and the meeting calls come after that.